Kenji has hard-coded a Python dictionary that maps short keywords to long prompts, and his teammates must edit application code to add one. He would rather keep each reusable prompt in its own file.

The Claude Agent SDK supports this through custom slash commands, which are prompt templates that users trigger with a shorthand name. Each command is a markdown file in `.claude/commands/`. The file begins with frontmatter holding two fields, `name` and `description`, and the expanded prompt follows. A file at `.claude/commands/slash-command-test.md` that reverses a sentence could read:

```markdown
---
name: slash-command-test
description: Reverse a sentence word by word
---
Reverse this sentence word by word: $ARGUMENTS
```

`$ARGUMENTS` receives whatever the user types after the command. When Kenji sets `setting_sources` in `ClaudeAgentOptions`, the list must include `"project"` for the file to load. A query of `/slash-command-test this is a test` then expands into the prompt.